**Two side effects avoided by copying a certificate**

An extra certificate authority (CA) on the tunnel and a replaced certificate on the host are both possible if setup is run anywhere except the first Docker Compose host of a Claude Enterprise MCP tunnel. To recover a certificate elsewhere, copy it over from the first host. Hosts using your own server certificate are the exception and receive your current certificate instead. The rule of copying and never running setup covers every added host.